**The `shell` frontmatter key in Claude Code skills**

`shell` is a skill frontmatter key that, together with the environment, determines which tool runs a Claude Code skill's injected commands (its `` !`<command>` `` placeholders).

```yaml
shell: powershell
```

- `shell: powershell` with the PowerShell tool enabled: the PowerShell tool runs them.
- `shell: bash` when bash isn't available: the invocation fails before any command runs.
- Any other combination: the Bash tool runs them when bash is available, and the PowerShell tool runs them when it isn't.